**Which Claude models can you pick in Descript's Underlord, and do people actually choose them?**

Underlord, Descript's AI video editing agent, offers three Claude tiers in its model picker. Sonnet models are the default for most users, Opus is for enterprise customers who prioritize quality, and Haiku suits fast, iterative sessions. In January 2026 the self-serve default was Claude Sonnet 4.5 and the enterprise model was Claude Opus 4.6. On uptake, Descript reported two figures: two-thirds of the models that users manually selected in the picker were Claude models, and more than two thirds of Underlord users either default to or select a Claude model.